The owner of a shared Linux build server named the company's startup program in the server's managed settings and assumed every desktop-app session over SSH would use it. Then a colleague's laptop connected without running it.

With Claude Desktop on 3P, an SSH host's managed settings can't enforce a corporate launcher (the organization's program that starts Claude Code) on their own. A device where `claudeCodeProcessWrapperEnabled` is `false` or missing ignores the launcher that the host names, whether the organization manages that device or not.

What happens next depends on the inference credential in that device's configuration. If it is a kind that is refused on a remote host, Claude Desktop refuses the SSH session at the start. With any other kind, Claude Desktop starts the Claude Code engine on the host directly, using that credential or the user's AWS or Google sign-in on the host.